Priya, a backend developer, keeps a sticky note recording how much freedom each Claude Code conversation had, so she can set it again the next morning. For direct terminal resumes she can mostly drop the habit. Claude Code restores the session's permission mode when she runs one of these without `-p`:

```bash
claude --continue
claude --resume <session-id>
claude --resume <name>
```

The last form counts only when the name matches one session. Four ending modes carry exceptions: `bypassPermissions` isn't restored, `plan` is dropped in certain cases such as `--fork-session`, `auto` returns only if the account still meets the auto mode requirements, and Manual gives way to a `defaultMode` from a settings file that takes effect. When Priya wants something other than the restored mode, she passes `--permission-mode` or `--dangerously-skip-permissions` to override it.